During a design review for a call-summary tool, someone raises a worry. Two hundred sales teams use the product through the Claude API, and if one of them misbehaves and Anthropic steps in against that team, the reviewer wants to know what happens to the other 199.

Claude Platform user profiles give each end customer its own record and a `uprof_` ID that travels with its inference requests. Anthropic can restrict or ban one user profile, and either measure is called an enforcement action. For as long as the action is open, Anthropic can refuse some or all inference requests carrying that profile's ID. Requests for the other teams aren't affected.

To see whether a team has an open action, retrieve its profile with `GET /v1/user_profiles/{id}` and read `enforcement_status` and `enforcement_actions`. On Claude Platform on AWS, those fields don't always report actions.